**`ALLOWED_AGENT_IDS`**

`ALLOWED_AGENT_IDS` is a variable that was added to the Managed Agents MCP server when the example moved to anthropics/claude-quickstarts. It controls which Claude Managed Agents agents the server can reach. When it is unset, the server's bearer token reaches every agent in the workspace, as it did in the old `cma-mcp` version. When it holds a comma-separated list, the server is limited to those agents.

```
ALLOWED_AGENT_IDS=<agent id>,<agent id>
```